**Changing a real site by describing the change**

When a site owner wants an edit that fits what already exists, the agent should draw on the site's current design system, content and data. The Claude marketplace listing for Webflow describes this behavior: the owner says in plain language what they want, and the change lands in the actual site. Webflow MCP, the link between Claude and Webflow, is what makes this possible.